**Google Cloud IAM and Claude Managed Agents**

On Claude Models on Google Cloud (Anthropic managed), Google Cloud IAM controls access to Claude Managed Agents, which is in beta on that platform. Two properties of this arrangement affect security planning. An IAM role applies to every workspace in its Google Cloud project, so it cannot confine a caller to a single workspace. Revoking Google Cloud access also leaves running sessions and scheduled deployments in operation, so those have to be stopped through Managed Agents itself, beginning with a `user.interrupt` event for a running session.